# Worked example: reading two resume dialogs in Claude Code

Priya uses the Claude Code CLI on a Max plan and meets a dialog on each of two sessions.

**A long refactoring session.** She reopens it after a long break and sees "Resume this conversation?". Pro, Max, and Ultra plans can show this dialog for a long conversation after such a break, or when resuming on a different model. Priya has already worked that morning, so she reads the estimate with care: it covers only what the saved conversation alone would take from her 5-hour usage limit and leaves out her earlier use. That share is spent when she types or sends the first message after **Resume**.

Her next task is an unrelated typo fix, so she selects **Start a new conversation**, where the estimate doesn't apply to the first message. Had the task depended on the refactoring discussion, **Resume** would have been right. She can return to the refactoring with `/resume`, and if the option says Claude can look up this conversation, she can mention the earlier work in the new one.

**An older session.** This one shows "This session belongs to another organization", because her sign-in changed after the conversation started. The same dialog can name another account or another workspace. If she stays signed in as she is, her current account receives the history, including files Claude read. **Copy to … and continue** would do that in a copy of the conversation, and **Continue, and don't ask again** would do it in the original. She wants the original sign-in, so she selects **Change login** and logs in to the account and organization in the **Started as** row.